**Q: I've counted Claude tokens on Amazon Bedrock and Microsoft Foundry with an `anthropic-version` header. I'm porting the script to Google Cloud (Google managed), so I just carry the header over, right?**

On this platform the version moves into the JSON body. The Google Cloud (Google managed) example for Claude's Token Count API (beta Messages API) passes it as a field spelled with an underscore:

```json
{
  "anthropic_version": "2026-10-21",
  "model": "claude-opus-5-5",
  "messages": [{"content": "Hello, world", "role": "user"}]
}
```

The four other cloud examples, Amazon Bedrock, Claude Platform on AWS, Google Cloud (Anthropic managed) and Microsoft Foundry, send the same value as a hyphenated header:

```bash
-H 'anthropic-version: 2026-10-21'
```

When you port the script, remove that header and add `anthropic_version` next to `model` in the body. The date `2026-10-21` stays the same.